An hour ago, a consultant exported a personal API key in her shell to test a script. Now, in the same window, she is about to restore the backup for a client's event-ticketing agents, which run on self-hosted Claude Managed Agents with Docker Compose.

Those leftover variables would not stay in the shell. Compose passes their values to your server, and the server uses them for model calls. Clear all three before running any Compose command:

```bash
unset ANTHROPIC_BASE_URL ANTHROPIC_API_KEY ANTHROPIC_AUTH_TOKEN
```

The restore has several stages, and every `docker compose` command in it should run in this same prepared terminal. If she opened a second window partway through, the `unset` from the first would not cover it, and any values set there could reach the client's server. She keeps the one terminal open from the first command to the last.